**Files in a message thread: copied or linked?**

Linked. A message thread on the Claude API (beta) is a conversation that the server keeps for a short time so that you send only new messages, and it holds files by reference. The thread has no copy of its own.

Suppose the create request (`"thread": {"type": "create"}`) includes a file and the agent then runs for thirty more turns. Those continue requests carry only the new messages, yet the file is still part of the conversation that the API rebuilds before it calls the model. Keep that file, and every other file that the conversation uses, available for as long as you use the thread.